`claude-fable-5` and `claude-mythos-5` identify Claude Fable 5 and Claude Mythos 5, an earlier release that is still served and can be selected by ID. In tier, limits and per-token pricing they match Claude Fable 5.1. The exception is the cache read price, which is $1 per million tokens on these two against $0.25 on Claude Fable 5.1. For new work, `claude-fable-5-2` is preferred.